**When win rate approaches 100%**

After some rounds of improvement on a Claude app, a variant may beat the saved baseline outputs on nearly every case under a pairwise judge. The win rate then stops telling variants apart. The remedy keeps the old baseline in place and also saves the saturating variant's outputs, so later results show one win-rate column against each set. The newly frozen outputs are the eval's second reference.